**Is there an API call to rename one of our permission groups?**

*We have a group called "Eng" that should be "Engineering". Can I change that programmatically through the Claude API?*

Yes. The Claude API has an Update RBAC Group endpoint, part of the beta organization API, that updates an RBAC Group's name:

```
POST /v1/organizations/rbac_groups/{rbac_group_id}
```

Put the group's ID in the path and send the new name in the JSON body. Two conditions apply. The RBAC Groups API is available to Claude Enterprise organizations only, and a group provisioned by an identity provider (source type `"scim"`) cannot be modified via the API. If your "Eng" group came from your identity provider, this endpoint will not rename it.